# Reading the Helm fingerprint pipeline, stage by stage

An MCP tunnel in Claude Enterprise lists its certificate authorities (CAs) under **Certificates** on the tunnel's page. To tell which entry a given install of the tunnel stack uses, you compute the SHA-256 fingerprint of that install's CA certificate. For a Helm install on release 3.0.0 or later that doesn't use your own server certificate, the command is:

```bash
kubectl -n mcp-tunnel get secret mcp-tunnel -o jsonpath='{.data.ca\.crt}' | base64 -d |
  openssl x509 -noout -fingerprint -sha256 | cut -d= -f2 | tr -d : | tr A-F a-f
```

1. `kubectl` extracts the `ca.crt` field from the `mcp-tunnel` secret in the `mcp-tunnel` namespace. For an install with another install name, write that name wherever `mcp-tunnel` appears.
2. `base64 -d` decodes the field into the certificate.
3. `openssl x509` computes the SHA-256 fingerprint.
4. `cut` keeps the value after the equals sign, and the two `tr` calls strip the colons and lowercase the letters.

The output is a string of 64 hexadecimal characters, which you compare with the entries under **Certificates**.

The input changes when the install uses your own server certificate. You then fingerprint a `ca.crt` file rather than the secret, and the file has to come from the CA that signed the `tls.crt` deployed on that install. A newer CA of yours may exist without being the signer.

The fingerprint matters most ahead of a revocation. Collect it for every install first, and only then ask an Owner or Primary Owner to revoke a CA. Any install left on a revoked CA fails its requests right away, and the failures continue until an Owner adds that CA again or you replace it.